The tool version `computer_20251124` is rejected by four models on Claude Models on Google Cloud (Anthropic managed): Claude Opus 5.6, Claude Sonnet 5.6, Claude Fable 5.2 and Claude Mythos 5.2. The last two reject it on every platform except Amazon Bedrock. Computer use itself is supported on the Anthropic-managed platform, and `computer_toolset_20260801` is the version to send instead. Beyond these cases, which tool versions the platform accepts is unconfirmed.